While chasing a port conflict, Amara noticed that Claude Code ran `lsof` and `pgrep` without asking her first. She remembered approving small commands like these one by one and wondered whether she had changed a setting by accident.

She had not. Claude Code keeps a bash auto-approval allowlist, a set of shell commands that are approved automatically, and it grew twice in March 2026:

- Version 2.1.71 (March 7, 2026) added `fmt`, `comm`, `cmp`, `numfmt`, `expr`, `test`, `printf`, `getconf`, `seq`, `tsort` and `pr`.
- Version 2.1.72 (March 10, 2026) added `lsof`, `pgrep`, `tput`, `ss`, `fd` and `fdfind`, reducing permission prompts for common read-only operations.

The two commands Amara saw came from the second batch, so her installation was on 2.1.72 or later.